The External Researcher Access Program provides free Anthropic API credits only for AI safety and alignment topics that Anthropic considers high priority. Its aim is to support researchers in those areas and lower their barrier to entry. At this time the program does not extend free credits to other fields of research. Anthropic concentrates its resources this way to maintain the sustainability of a program that is both free and high in volume.